Birdwatchers using a field-notes app want to snap a photo, attach several seasons of their written sightings, and ask what they saw. The product manager also hopes the app can draw an illustration of the bird. The backend already calls Claude Sonnet 4.6, and the developer has been planning a separate service that would turn photos into captions first.

That captioning step is unnecessary. Claude Sonnet 4.6 (`claude-sonnet-4-6`) accepts both text and images as input, so the photo and the notes can go into the same request. Its context window, the amount of material it can take into account at once, is 1M tokens, which leaves room for a long sighting history.

Output is a different matter: Claude Sonnet 4.6 generates text. It can describe the bird and discuss the notes, but the illustration has to come from somewhere else.